**How does the restock skill in Anthropic's Small Business plugin avoid over-ordering?**

Two of its rules address this. First, the restock skill tells Claude not to reorder a zero-velocity item, meaning a product with no sales. Second, it tells Claude not to size a reorder without subtracting what is already inbound, meaning stock that has been ordered and has not yet arrived.

The reason the skill gives for the inbound rule is about cash: "Double-ordering a slow item buries cash for years." If filters are already on the way from a supplier, Claude is told to take that quantity off the new order before proposing it.